**`connectors.rbacRoles.list` in the Anthropic TypeScript SDK**

`client.beta.organization.connectors.rbacRoles.list(connectorID, { ...params })` lists the RBAC (role-based access control) roles for one of an organization's connectors. This beta method takes the connector's ID positionally and then a params object. It sends GET /v1/organizations/connectors/{connector_id}/rbac_roles and returns a `BetaConnectorRBACRolesPageCursor`.

```ts
// GET /v1/organizations/connectors/{connector_id}/rbac_roles
await client.beta.organization.connectors.rbacRoles.list(connectorID, { ...params });
```